**Recognizing an RBAC Role in JSON**

An object with an ID like `rbac_role_016J8xVtKpDq3Wy9ZmN2hR4s`, the name "Project Editor" and timestamps like `"2024-10-30T23:58:27.427722Z"` in `created_at` and `updated_at` is a sample RBAC Role from the Claude API. Without the timestamps it reads:

```json
{"id": "rbac_role_016J8xVtKpDq3Wy9ZmN2hR4s", "display_name": "Project Editor", "source": {"type": "built_in"}, "type": "rbac_role"}
```

Here `source` marks the role as built-in. Objects of this shape come from List RBAC Roles, `GET /v1/organizations/rbac_roles`, which only Claude Enterprise organizations can call.